The design-system skill in Anthropic's Design plugin gives Claude extra instructions that depend on which connectors are available. If a design tool is connected, Claude is told to audit components directly in Figma, checking naming, variants and token usage, and to pull component properties and layer structure for documentation. If a knowledge base is connected, Claude is told to search for existing component documentation and usage guidelines and to publish updated documentation to the team's wiki.